The customizable map is the grouped overview of a study profile that `/law-student:customize` shows before asking what to change. This skill belongs to the law-student plugin in Anthropic's claude-for-legal repository. The map has eight groups: student profile, current classes, learning style, outline preferences, bar prep, seed materials, study workflow and integrations. The last group, integrations, reports the status of document storage and of a flashcard app if there is one, along with fallbacks.